**Upgrade checklist: Claude Code 2.1.293 (October 7, 2026)**

Work through the items that match your role.

**Anyone using Haiku on the Anthropic API**
- [ ] Note the new default. The release added Claude Haiku 5.5 (`claude-haiku-5-5`) as the default Haiku model there, with 1M context.
- [ ] Update cost estimates. Pricing was $0.10/$0.50 per Mtok (million tokens), rising to $0.50/$2.50 for prompts over 100K.

**Status line authors**
- [ ] If a script displays subagents, read `agentType`. The field was added to the `subagentStatusLine` payload so that custom subagent types can be distinguished.

**Mod authors** (mods are plugin code that hooks Claude Code events)
- [ ] Decide which tools the model should see immediately. `$.tool.register` gained `isDeferred`, and the value `false` places a tool's schema in the prompt from the start instead of behind tool search.

**Cloud session users**
- [ ] Stop counting on the 2.1.290 fix for sleeping sessions, because it was reverted. If a container restart loses a pending `/loop` wakeup or scheduled task, Claude gets no notice and the session remains asleep.

**Claude Tag (Claude in Slack) admins**
- [ ] Revisit channel rules. The cap went from 20 to 50, for each workspace and for the organization-wide Slack page.
- [ ] Expect no intro post in announcement channels, where only admins can post. Claude was changed to join those without one.